Pursuit, a Claude marketplace plugin for teams selling to the public sector, describes its job as having two parts. The first is signaling opportunities, and the second is routing those opportunities into its users' workflows. Its listing puts it this way: "we don't just signal opportunities, we route them into your workflows". Pursuit says the routing is there so that users are constantly generating pipeline, the sales term for prospective deals.